**Two ways past `was issued on a different platform`**

`fallback_credit_token: was issued on a different platform` tells a developer that the credit token in the retry came from another platform. It is a 400 `invalid_request_error` in fallback credit, the beta that spares a refused conversation a second caching charge when it is retried on another Claude model. The developer can respond in either of two ways. One is to send the retry on the platform that issued the token. The other is to stay on the current platform and remove the token from the request.